Claude Code's auto mode classifier charge notice reads:

```text
We're changing auto mode to no longer charge for classifier requests in Claude Code. However, this session isn't eligible.
```

It tells you that the server's checks aren't reaching this session. Auto mode uses a classifier to check actions before they run, so Claude Code falls back to sending classifier requests of its own. Auto mode continues to function, and those requests are counted toward your account's token usage as before. The exception is when the API has stopped accepting Claude Code's own classifier requests.